An `unknown option` error when starting Remote Control on a Claude Code version earlier than v2.1.248 could come from the order of the flags. A command that placed a global `claude` flag in front of the `remote-control` verb and also passed Remote Control's own flags failed on those versions, because the leading global flag kept `claude remote-control` from accepting its own flags.